If a Claude API client runs as an Azure Function, it can request a Microsoft Entra JSON Web Token (JWT) for its assigned identity from a token endpoint local to the platform, then hand that JWT to Anthropic for exchange. The same pattern covers App Service, Container Apps, VMs and VM Scale Sets, and it is called the managed identity path of Workload Identity Federation. Should the client move to Azure Kubernetes Service (AKS), set up Entra Workload Identity instead.